**A confirmation after signing in through the browser**

A user who completes a browser sign-in and then sees Claude Code ask for confirmation, with No already selected, is seeing behavior introduced on December 18, 2026 in version 2.1.353. Some sessions can't put that question to the user, and the release directed those to `/mcp`. The step was added for MCP sign-ins begun from a link that Claude handed to the user.